Opportunity reads in the `crm-autopilot` skill (Anthropic's small-business plugin) give each Salesforce field a specific job. `Name` is shown to the owner and fuzzy-matched against the email subject or meeting title. `StageName` discrepancies are flagged and never changed. `Amount` is flagged if a recent email or meeting implies a change. `CloseDate` is flagged if it lies in the past on an open opportunity. `NextStep` is read, with updates proposed during cleanup. `OwnerId`, resolved to `Owner.Name`, is shown and never changed. `IsClosed` is the open-pipeline filter.